Blocking all write routes under `/v1/memory_stores` on Claude Platform on AWS calls for an AWS IAM deny on four actions:

```text
aws-external-anthropic:CreateMemoryStore
aws-external-anthropic:UpdateMemoryStore
aws-external-anthropic:ArchiveMemoryStore
aws-external-anthropic:DeleteMemoryStore
```

One indirect path stays open. Attaching a store to a session defaults to `read_write` access, which lets that session's agent write to the store, and any principal allowed `CreateSession` can still make such an attachment.